**My app lets users pick a Claude model. I'd rather not hardcode a list of which ones handle async tools. Alternatives?**

Ask the Models API at runtime. Async tools, launched on the Messages API on December 9, 2026, let an application answer a slow tool call with a `tool_result` block whose `status` is `"running"` and deliver the result later. With that launch, code on the Claude API could read this value for a model from the Models API:

```
capabilities.async_tools.supported
```

Use it to decide whether to offer the async flow for the model a user selects. This check applies to the Claude API; for other platforms, consult "API support for async tools." Getting the types for async tools required updating to the latest version of the SDK.